# Decision guide: an MDM profile on a device that could use the Enterprise Admin Console

The Enterprise Admin Console holds the configuration for Claude Desktop on third-party (3P) in an organization's settings on claude.ai. A device may also carry a mobile device management (MDM) profile with configuration keys for the app. What the profile contains decides which configuration the app follows. Two classes of key matter: keys that restrict the deployment mode, and app-behavior keys.

| The profile contains | What Claude Desktop does |
| - | - |
| A key that restricts the deployment mode | Ignores the console |
| Only app-behavior keys | Applies the console's configuration, except for keys that it takes from the profile alone |
| Any other key, with no key that restricts the deployment mode | Uses the profile until the user moves the device to the console by signing in |

**To keep a device off the console,** include a key that restricts the deployment mode. This also affects a device that has already moved: it stops using the console's configuration at its next launch.

**To let the console govern the device,** limit the profile to app-behavior keys, and expect the profile-only keys to remain exceptions.

**To let users move over from an existing profile,** leave its keys in place and confirm that the device runs Claude Desktop 2.37337.0 or later, which the move by sign-in requires. After the move, the app takes only a few keys from the profile. That holds even where the console leaves a setting unset, so the profile doesn't act as a general fallback.